The one IT person at a forty-employee shop has not linked any business system to Claude. The owner asks whether the quoting workflow can be tried this week with an emailed request and some exported files.

It can. The `rfq-to-quote` skill in the Claude for Manufacturing plugin requires no connectors, which are live links to a plant's systems. It runs on a pasted RFQ (request for quote) and file exports, with every missing piece labelled. Where connections exist, it reads Microsoft 365 and either NetSuite or Infor M3. For the design step and CAM hours it uses Autodesk Fusion, which means the desktop app, open, with the connector.

The RFQ and its drawings can come from Microsoft 365 mail and attachments, from a folder, or pasted in. Accepted forms are PDF, XLSX, DOCX, image, email body and STEP.